**What the Pathmode MCP Server gives AI agents**

The Pathmode MCP Server, described in the Pathmode plugin listing in the Claude marketplace, supplies AI agents with three kinds of material. The first is structured specifications, made up of objectives, outcomes, constraints and edge cases. The second is dependency graph analysis, which covers the critical path, bottlenecks and cycles. The third is workspace strategy context.